**Looking up a Claude model's token limits**

An application calling the Claude API may need two limits for a given model: how many tokens its input context window can hold at most, and how high a request's `max_tokens` parameter can be set. The Models API (`GET /v1/models`) reports both per model, as a number or as null, so code has to handle a null value. The context window limit is in `max_input_tokens`, and the ceiling on the parameter is in a field that shares its name, `max_tokens`.